Adaptive thinking is the mode in which Claude Haiku 5.5 determines for itself when to think and how much thinking to do. It is new relative to Claude Haiku 4.5, and it is on by default, so a Claude API request to Claude Haiku 5.5 gets adaptive thinking without mentioning thinking at all. The optional `effort` parameter works alongside it to balance response quality against speed and cost.